**Will an exception in my tool kill the whole agent run?**

*I'm adding custom tools to an app built on the Claude Agent SDK. If one of my handlers blows up halfway through, does `query()` fail and take the conversation with it?*

No. A custom tool is a function you write and expose to Claude through the Agent SDK's in-process MCP server, and that server catches any exception your handler leaves uncaught. It hands the failure back as an error result, and the agent loop keeps running. This is true in both the Python and TypeScript SDKs.

So the choice you make about error handling is a choice about wording. Letting the exception escape or catching it yourself changes the text Claude reads about the failure. It has no bearing on whether the query survives.